**Q: If I add a model to `src/lib/models.ts` in the road trip planner, does that cover both the picker and the server validation? I believe it's one list.**

It is one list. In the road trip planner, a Claude Managed Agents quickstart in anthropics/claude-quickstarts, the model picker in the UI and the server-side check share the list in `src/lib/models.ts`. A request that names a model missing from that file gets a 400 with `model must be one of: ...`. The fix is to add the model to the list, and because both sides read it, that single edit updates the picker and the check together.